Kenji, a sales engineer at a hospitality group, is about to mock up a booking page with Claude. He has collected logos and old slide decks in a folder, assuming he must supply them each time. The group also runs two hotel brands that look nothing alike.

He can skip the folder. In Claude Design, after a designer sets up the organization's design system (its brand, typography, color palette, and component patterns), all projects created within that organization use it automatically. Team members like Kenji don't upload brand assets and can simply start creating.

The two brands aren't an obstacle either. An organization can have multiple design systems in Claude Design, for instance one for each brand or sub-team, so the group's designers can set up a separate system for each hotel brand.